**The life of a `slab/` object in an EFS customer-held bucket**

Retained data for Enterprise Frontier Safeguards (EFS) can live in an Amazon S3 bucket that the customer owns. Following one object under `slab/` shows how the CloudFormation template divides Anthropic's permissions. The same grants and rules hold under `safeguards-data/slab/`. In role names, RoleDigest is a 20-character value specific to the stack.

The object arrives through `anthropic-efs-${RoleDigest}-ingest`. This role holds three S3 actions for `slab/` and `media/`: `s3:PutObject`, `s3:AbortMultipartUpload` and `s3:ListMultipartUploadParts`. Reading the object back or deleting it is outside its policy. The upload must use TLS, since the bucket policy's `RequireTls` statement denies `s3:*` to all principals when `aws:SecureTransport` is `"false"`.

The bucket encrypts with its own KMS key. The ingest role may call `kms:GenerateDataKey` and `kms:Decrypt` on that key under one condition, which the KMS grants of the read and maintenance roles share:

```yaml
Condition:
  StringEquals:
    kms:ViaService: {"Fn::Sub": "s3.${AWS::Region}.${AWS::URLSuffix}"}
```

These roles can therefore use the key only through S3. The media erasure role has no KMS grant at all.

Later, `anthropic-efs-${RoleDigest}-maintenance` may read the object, write it again or soft-delete it with `s3:DeleteObject`. Its reach covers `slab/`, `media/` and `slab-manifest/`, and it also reads the reports under `inventory/` and the bucket's configuration and policy. It lacks `s3:DeleteObjectVersion`, so it never removes a version.

No other principal can remove that version by request either. The statement `NobodyHardDeletesSlabVersions` denies `s3:DeleteObjectVersion` on both slab folders to everyone. The lifecycle rules still remove versions. An owner who wants to empty the bucket must first remove that statement.